A developer runs a recipe suggestion site in Ruby. When a call to Claude hangs, a visitor could be left watching a spinner for far longer than anyone would wait for a dinner idea, so she wants slow calls cut off early.

The Anthropic Ruby SDK gives non-streaming requests 10 minutes by default before they time out. The `timeout` option, expressed in seconds, replaces that limit. Passing it to the client constructor changes the default for every request, while putting it in `request_options` affects a single call.

```ruby
# Every request from this client: 20 seconds
anthropic = Anthropic::Client.new(timeout: 20)

# This request only: 5 seconds
anthropic.messages.create(
  max_tokens: 1024,
  messages: [{role: "user", content: "Suggest a quick pasta dish."}],
  model: :"claude-opus-5-6",
  request_options: {timeout: 5}
)
```

She sets 20 seconds site-wide and keeps the 5-second override for the quick suggestion box.